**Will my nightly limit-setting job clear out the pending queue as a side effect?**

*The job posts new per-user limits for Claude Enterprise members, some of whom have asked for more usage.*

No, those requests will stay open. `POST /v1/organizations/spend_limits` sets the member's spend limit but does not transition a pending spend limit increase request.

When a member has a request waiting, call `POST /v1/organizations/spend_limit_increase_requests/{id}/approve` instead. It writes the same per-user spend limit row as the direct call, and it resolves the request too. That matters to the member, because a `pending` request blocks them from sending a new one. Both Spend Limits API calls are `POST` endpoints, so the Enterprise Admin API key needs the `write:spend_limits` scope.